**A shared request builder that works for direct calls and fails for batches**

One helper function may assemble request parameters for both direct Claude API calls and Batches API submissions. If direct `client.beta.messages.create(...)` calls in Python succeed while the batched versions are rejected, look for refusal-recovery settings that the helper adds to everything. The beta parameter that lets a backup model such as `claude-opus-4-8` answer after a refusal is one the Batches API refuses to accept. That parameter is `fallbacks`, and the helper should omit it on the batch path.